Code that logs tool activity from the Claude API can tell Anthropic-run calls from client tool calls by reading the ID prefix. In the example below, the search for quantum computing news has an `id` starting with `srvtoolu_`, so it belongs to a server-executed tool:

```json
{
  "type": "server_tool_use",
  "id": "srvtoolu_01A2B3C4D5E6F7G8H9",
  "name": "web_search",
  "input": { "query": "latest quantum computing breakthroughs" }
}
```

The prefix exists to distinguish these calls from client ones, and the block that carries it has the type `server_tool_use`.